# Worked Example: Reading a Zoom Webhook Event

The Zoom plugin, a partner-built Claude plugin in anthropics/knowledge-work-plugins, shows the structure of a Zoom webhook event in its webhooks reference with this sample:

```json
{
  "event": "meeting.started",
  "event_ts": 1234567890,
  "payload": {
    "account_id": "account_id",
    "object": {
      "id": "meeting_id",
      "topic": "Meeting Topic",
      "host_id": "host_user_id",
      "start_time": "2024-01-15T10:00:00Z"
    }
  }
}
```

**Step 1: read the outer layer.** The JSON object has exactly three top-level fields. `event` is the event's name, `event_ts` is a number, and `payload` is a nested object.

**Step 2: open the payload.** It contains `account_id` and `object`. In this `meeting.started` sample, `object` describes the meeting through four fields: `id`, `topic`, `host_id` and `start_time`. The topic is therefore found at `payload.object.topic`.

**Step 3: branch on the name.** Suppose the goal is a one-line activity log. According to the reference, Zoom sends `meeting.participant_joined` when a participant joins and `meeting.participant_left` when one leaves. It sends `meeting.sharing_started` when a screen share begins and `meeting.sharing_ended` when the share finishes. A function that receives the parsed JSON can map each name to a message:

```js
function describe(body) {
  switch (body.event) {
    case "meeting.started":
      return `Started: ${body.payload.object.topic}`;
    case "meeting.participant_joined":
      return "Participant joined";
    case "meeting.participant_left":
      return "Participant left";
    case "meeting.sharing_started":
      return "Screen share started";
    case "meeting.sharing_ended":
      return "Screen share ended";
    default:
      return body.event;
  }
}
```

With the sample as input, the function returns `Started: Meeting Topic`. It reads from `object` only for `meeting.started`, because that is the one event for which the reference shows the fields.